**Q: My company just added me to its Claude Team plan. The login has my name on it, so I assume I'm the one in charge of the account and everything in it?**

That assumption is mistaken. On Claude for Work, which covers the Team and Enterprise plans, the organization designates a Primary Owner, and that person manages your Work account along with all data associated with it. In practice, the Primary Owner can request access to your user data through data exports and can remove your access to the account if necessary. The arrangement is the same whether your company bought Team or Enterprise: management of members' accounts and their data rests with the designated Primary Owner.